Priya maintains an internal helpdesk bot for a logistics company. Her bot's public URL accepts any POST request, and she wants to know how other chatbot builders tell a real message from Zoom apart from a forged one.

The Team Chat samples reference in the partner-built Zoom plugin for Claude, kept in the anthropics/knowledge-work-plugins repository, analyzes 10 official Zoom Team Chat sample applications. It reports that all of them verify webhook signatures. A webhook here is the HTTP request Zoom sends to the bot's server after a user action. The check starts from two request headers:

```javascript
const signature = req.headers['x-zm-signature'];
const timestamp = req.headers['x-zm-request-timestamp'];
```

The timestamp and request body go into an HMAC-SHA256 hash, and the result is compared with the `x-zm-signature` value. Priya can add the same check before handling any event.